**Decision guide: which part of the Scapegoat plugin answers which need**

Scapegoat is a plugin in the Claude marketplace. The questions below match common concerns to what its listing says it includes.

**Do you want to approve actions before Claude takes them?** Scapegoat has a guard that stops commits, pushes, `terraform apply` and remote writes. Those four stay blocked until you type yes.

**Do you suspect that some of your existing tests are noise?** The `test-audit` component is meant for that. It audits tests that are already written, and it can work at three sizes: a diff, a single file or a whole suite. A diff suits a question about the tests in one change, while the whole suite suits a broader cleanup. Whichever you choose, each test receives one of four verdicts (keep, merge, rewrite or delete) together with the reason for it. The listed goal is for the suite to lose its noise.

**Do you need to know when the plugin runs?** Scapegoat uses four hooks, each of which runs at a specific moment:

| Hook | When it runs |
|---|---|
| `PreToolUse` | Before a tool call |
| `SessionStart` | When a session starts |
| `Stop` | When Claude finishes responding |
| `SubagentStart` | When a subagent starts |

**Does your work involve subagents?** One of the four hooks, `SubagentStart`, is tied to the moment a subagent starts, separately from `SessionStart`, which is tied to the start of the session.